**Q: I've seen people mention `/analyze` for Claude. What is it and where does it come from?**

`/analyze` is a skill in the Data Analyst plugin, whose plugin name is `data`, published in Anthropic's GitHub repository anthropics/knowledge-work-plugins. Its job is to answer data questions at any depth, from a quick lookup through a full analysis up to a formal report. You invoke it by writing the command followed by your question in ordinary language:

```
/analyze <natural language question>
```

One of the skill's own examples is a simple lookup:

```
/analyze How many new users signed up in December?
```

The plugin is designed primarily for Cowork, Anthropic's agentic desktop application, and it also works in Claude Code.